Effort first, tier second is the order for finding a cheaper Claude configuration that still meets a quality bar. Take a classification service: its developer sweeps effort on the present model and sees `low` pass the eval. Only then does the service move down exactly one tier, restart at that tier's default effort and work downward notch by notch, running the eval each time. With no cheaper tier left, model selection has nothing more to save. This procedure is the stepping-down method.